**We moved to Claude Platform on AWS. Do 401 and 402 still mean what I'm used to?**

The error types are the same, and each has an AWS-specific place to look. A 401 `authentication_error` still signals an issue with your credential. On Claude Platform on AWS it can also indicate a problem with your AWS credentials or with the request's SigV4 signature, so include both in your checks.

A 402 `billing_error` still means an issue with billing or payment information. The difference is where you review it: users of Claude Platform on AWS check their payment details in AWS Marketplace, whereas the usual place for this check is the Claude Console.